**Q: A colleague told me that Anthropic's design principles for Claude skills boil down to three ideas: progressive disclosure, composability and portability. Did she get that right?**

She did. Anthropic's "Complete Guide to Building Skills for Claude" lists exactly those three as the core design principles for skills, which are folders of instructions and optional resources for Claude. Progressive disclosure is a three-level loading system that minimizes token usage while maintaining specialized expertise. Composability reflects the fact that Claude can load multiple skills at the same time, so each one should work well alongside others. Portability means that a skill works identically across Claude.ai, Claude Code and the API, provided the environment supports any dependencies the skill requires.